Test case generation and output comparison mode were a pair of prompt-testing features that Anthropic shipped in the Developer Console on July 9, 2024. The first used Claude to create test cases for a developer's prompt automatically. The second displayed the outputs of different prompts next to each other so that they could be compared. Both were available in the Developer Console at console.anthropic.com.